**Verified status and running npm or PyPI packages**

Verified status lets an organization's plugin in the Claude plugin directory run packages from npm or PyPI. For npm, an exact version is required:

```bash
npx -y <package>@1.2.3
```

Python requires `uv run` with `--locked` or `--frozen`, plus a committed `uv.lock`. Hooks, skills, and scripts need a lockfile as well. A finding marked **Blocking** still stops the submission, for example a `node_modules` folder beside `package-lock.json`, or a `package-lock.json` with Git conflict marks.